**Q: Just checking before I try it: Felt Maps has tools for looking through connected data sources, and also for getting a table onto a map, right?**

Right on both counts. The Felt Maps plugin on the Claude marketplace lists six data source tools. Three are named for browsing or inspecting: `browse_data_sources`, `browse_data_source_tables` and `inspect_data_source_table_columns`. One is named for fetching rows and columns: `get_tabular_data_from_data_source`. The last two refer to maps and layers: `add_data_source_table_to_map` and `create_layer_from_data_source`. The listing says the Felt MCP server lets Claude query connected databases and storage with spatial SQL, and it names Databricks, Snowflake, BigQuery, PostgreSQL and S3.